Objects that Anthropic writes to a customer-owned Amazon S3 bucket for Enterprise Frontier Safeguards (EFS, in beta) must be left as they are. While a workspace uses the bucket, that includes leftover objects under `slab/`, `slab-manifest/` and `media/` that no lifecycle rule deletes. If you can't keep them, contact your Anthropic account team. The exception is when you're deleting the storage destination, the step that ends Anthropic's use of the bucket.